Rosa runs a small bakery and wants a realistic photo of a lemon tart for her weekend flyer. She opens Claude, describes the golden crust and the glossy filling, and expects a finished picture to come back.

Claude is the wrong tool for that part of the job. It doesn't generate photos or illustrations the way image-generation tools do, so for the tart picture Rosa needs a camera or a dedicated image generator.

Two related jobs do fit Claude. If she uploads a photo of her tart, Claude can view and analyze it. And if she wants to understand her weekly sales, Claude can build a chart right in the conversation. That visual feature is in beta on Claude web and desktop.